A support team lead, Devon, wants an app that posts status notes on Zoom tasks, reads the discussion back for a weekly digest and clears out notes posted by mistake. The question is which permission each action takes.

Those notes are comments in Zoom Tasks. The Zoom plugin for Claude in anthropics/knowledge-work-plugins carries a granular OAuth scopes reference, a file of tables pairing each Zoom API endpoint with its permission strings. For comments, "Add a comment to task" uses `tasks:write:comment`, "Delete a task's comment" uses `tasks:delete:comment`, and "Get a task's comments" uses `tasks:read:comments`.

The spelling matters: write and delete use the singular `comment`, while read uses the plural `comments`. Each has an `:admin` form as well, namely `tasks:write:comment:admin`, `tasks:delete:comment:admin` and `tasks:read:comments:admin`. Devon's app performs all three actions, so it needs one scope from each pair.